A backend developer at a travel company hosted a tool server that spoke MCP over SSE, and the company's gateway expected a particular header on incoming requests. To reach it from Claude Code, he had planned a small local proxy whose only job was to attach that header.

Claude Code handled both parts directly by May 2025. Version 0.2.54 (April 2, 2025) added support for the MCP SSE transport, so SSE servers like his could be connected. Version 0.2.106 (May 9, 2025) let MCP SSE server configs specify custom headers.

With 0.2.106 or later installed, he put the header in the server's config and dropped the proxy idea. A version from 0.2.54 up to just before 0.2.106 had the transport but predated the custom header support.